Farah runs internal tooling at a mid-sized software company, and her manager wants to know which individual people in the organization were active on a particular Tuesday. A company-wide total won't answer that, so she needs data broken down person by person for one date.

The Claude API's organization analytics section has an endpoint for this, called List User Activity. It returns per-user activity for a given day. Farah sends a GET request:

```
GET /v1/organizations/analytics/users
```

The endpoint uses cursor-based pagination, meaning results arrive in pages and a cursor marks the place to continue from. Farah's script therefore keeps requesting pages until it has collected them all, because the first response may not include every user.